Daniel is preparing Claude Desktop for two hundred engineers at a game studio. His draft onboarding note asks each person to type in the addresses of the studio's Git server and build cache so that commands in Code sessions can reach them. He would prefer to decide that list once.

His MDM profile holds the whole configuration, including the connection to the studio's inference provider. A profile of that kind sets the hosts that shell commands in Code sessions can reach itself, in the `allowedEgressHosts` key. Daniel lists the hosts in that key, and every device the profile targets gets the same settings.

The key belongs only in a profile that also sets a connection. With `allowedEgressHosts` and no connection, the profile replaces the user's configuration, and Claude Desktop starts with nothing to connect to.